Ingrid writes systems tools in Rust and has a small MCP server she ships as a crate. She isn't sure whether a Rust project can be listed at all, or whether she could point the listing at her company's own crate host.

Rust crates are supported: the MCP Registry, currently in preview, has a Cargo package type. It accepts only the official crates.io registry at `https://crates.io`, so the company host is out and the crate must be on crates.io. In `server.json`, which describes her server to the registry, Ingrid adds this to the `packages` array:

```json
{
  "registryType": "cargo",
  "identifier": "widget-mcp",
  "version": "0.3.0",
  "transport": {
    "type": "stdio"
  }
}
```

`"cargo"` marks the package type and `identifier` is the crate name, while the top-level server `name` would be something like `io.github.username/widget-mcp`.